`message.JSON.ID.Raw()` returns, as a string, the raw JSON for the `ID` property of a response struct in the Anthropic Go SDK for the Claude API. It illustrates the general pattern for any property the struct defines: find the property's entry under `JSON` and call `Raw()` on it. In the snippet, `message` stands for a response struct such as the result of `client.Messages.New()`.

```go
rawID := message.JSON.ID.Raw()
```